Sometimes an eval runner for a Claude app receives the streamed output but never sees `model`, `usage` or `stop_reason`, which leaves the report with no way to compute cost or mark truncated responses. This happens when the app is reached through a streaming proxy or wrapper that doesn't pass those fields on. To make them recordable per case, propose exposing them through a small, additive edit to the wrapper's final event.